**Q: Quick check: once a Managed Agents session on my own sandbox ends, the transcript disappears and the setup counts as ZDR, right?**

Neither part holds. Sessions in Claude Managed Agents (beta) are stateful resources, and their transcripts persist until you delete them. That remains true when the session targets a `self_hosted` environment, where a worker on your infrastructure runs the tool calls.

On zero data retention (ZDR), the feature is not eligible. The one exception is self-hosted Managed Agents under Legacy ZDR. Moving only the sandbox to your machines doesn't create eligibility: Anthropic keeps running the agent, and tool inputs and outputs still flow to its side. To remove a transcript, you have to delete it yourself.